Moving a wedding-seating planner to a freshly created workspace left Amara with a question: could she keep her existing `ant` CLI sign-in named `other-ws`, or did she have to start over under a new name?

She can keep it. The `ant` CLI, the Claude API's command-line tool, stores each sign-in under a named profile, and retargeting a profile takes two steps in order. She writes the new workspace ID into the profile first, then signs in under the same profile so that a token is minted for the new workspace:

```bash
ant profile set workspace_id wrkspc_01... --profile other-ws
ant auth login --profile other-ws
```

Stopping after the first command is not enough, because the edit does not rebind credentials that were already issued. The second command has a side effect: a sign-in that names a profile makes it the active profile. Running `ant profile activate default` switches back to her everyday profile.